The `POST /mcp` route is the core of the `build-mcp-server` skill's TypeScript scaffold, which serves MCP over Express in stateless mode. Each request gets a new `StreamableHTTPServerTransport` with no session ID generator; the transport is closed when the response closes, connected to the server, and handed the request. The app listens on `PORT` or 3000.

```typescript
const app = express();
app.use(express.json());

app.post("/mcp", async (req, res) => {
  const transport = new StreamableHTTPServerTransport({
    sessionIdGenerator: undefined, // stateless
  });
  res.on("close", () => transport.close());
  await server.connect(transport);
  await transport.handleRequest(req, res, req.body);
});

app.listen(process.env.PORT ?? 3000);
```